**Restricting which built-in tools an agent gets**

Unless told otherwise, an agent built on the TypeScript Claude Agent SDK had every built-in tool, with `disallowedTools` available to filter some out. Naming the exact set instead became possible in release 0.1.57. A list of names acted as a strict allowlist, an empty array turned off all built-in tools, and `{ type: 'preset', preset: 'claude_code' }` supplied all default tools. Each of these values went in the `tools` option:

```ts
tools: ['Bash', 'Read', 'Edit']
```